**Our mail provider's setup sheet offers two choices, 465 and 587 with STARTTLS. Which should I pick for the alert emails from self-hosted Claude Managed Agents, or does it not matter?**

It matters: pick 587. A self-hosted Claude Managed Agents server talks to its SMTP server only with STARTTLS, and it refuses to start when `mail.port` is `465`. A wrong choice here stops the whole server from coming up, not only the email feature.

You don't need to write the port at all, since an unset `mail.port` means `587`:

```yaml
mail:
  host: smtp.example.com
  from: cma-server@example.com
  recipients:
    - alerts@example.com
```

The SMTP server must offer STARTTLS with a certificate that your server trusts, and your server must be able to reach it directly on that port.